Getting a generated report onto your own machine starts with the Messages response that produced it. When the code execution tool or a skill creates a file, its `file_id` appears in that response's `bash_code_execution_tool_result` content block. Two Python SDK lines against the Claude Files API then fetch and store it, using `client.files.download` and `write_to_file`:

```python
file_content = client.files.download(file_id)
file_content.write_to_file("downloaded_file.txt")
```

This applies to generated files only; a file you uploaded yourself returns a 400 error.